When a user may choose several options in an MCP (Model Context Protocol) elicitation request and the values are readable enough to show as they are, the schema is an array whose required `items` object lists plain strings:

```typescript
items: {
  type: "string";
  enum: string[];
};
```

Around it sit `type: "array"` and four optional fields: `title`, `description`, `minItems` and `maxItems`. No separate display name accompanies any value. Proposal SEP-1330 (created 2025-08-11) named this TypeScript shape `UntitledMultiSelectEnumSchema`. That proposal reflects the design as accepted; check the current MCP specification for later changes.